A customer hub, a research buddy and a feedback generator are three things a person might set up in the Claude apps, and all three are examples of the same feature: Projects. They fit there because projects store knowledge that Claude references, and files uploaded once stay available to all chats in the project. Process-oriented work such as blog drafting or PDF creation is an example of a different feature, Claude Skills.